The Fastmail MCP server lets Claude act on everyday requests, according to Fastmail's Claude marketplace listing. With Claude pointed at the server, a user can ask “what’s on my calendar tomorrow?”, “draft a reply to Sarah’s email about the Q3 budget”, or “find my dentist’s address in my contacts”. Fastmail says Claude will do these things against the user's real Fastmail account. MCP is an open standard for how AI clients talk to external data and tools.